**Q: So our MCP server doesn't only return data, it also shows interactive UI to the user. Is there some special submission type for that in Claude's directory, or do we go in with everyone else?**

What you've built is an MCP App: a remote MCP server that surfaces interactive UI. It goes into the Connectors Directory the same way as any other remote server. Open the developer portal at claude.ai/directory/manage, select **Submit new**, and choose **MCP connector**.

The one addition is carousel screenshots for the directory listing, which an MCP App submission must include. Prepare 3–5 images in PNG format, each at least 1000px wide. The usual connector requirements still apply, including an `https://` URL, tool annotations, and OAuth 2.0 if your tools act on a user's account.